Because social studies inquiry lessons always include written analysis questions, a student worksheet is never optional for them. It begins with the line "See your Source Packet for Source A and Source B." That packet is produced when sources are registered, and it pulls each one in with a single `from_shared` reference and adds a one-line "Read these with the worksheet" note. Anthropic's `k12-lesson-plan-creation` skill names these documents `student_materials` and `source_packet`, emitted by Claude in `lesson.json` together with `lesson_plan` and `observation_template`.